**Textbook passage: migration changes that reach beyond the request definition**

Many fixes for Claude Opus 5.6 amount to editing a field in a Messages API request. Three of them also touch code or data around the request, which makes them easy to underestimate.

*The agent loop.* An agent loop is the code that carries out Claude's tool calls and returns results. On Amazon Bedrock, Claude Opus 5.5 and Claude Sonnet 5.5 accept the `computer_20251124` computer use tool, but Claude Opus 5.6 answers it with a 400 error. Declaring `computer_toolset_20260801` and dropping the earlier beta header are only part of the move, because the loop must be updated too.

*The stored history.* With the MCP connector, Claude Opus 5.6 refuses certain server names. A name such as `localhost:8080`, with its colon, fails, whereas a short name of ASCII letters, digits, hyphens and underscores such as `example-mcp` passes. This holds for code arriving from Claude Opus 5.5, 5, 4.8, 4.7, 4.6, 4.5 or 4.1, or Claude Sonnet 5.5 or 5. Renaming the server in `mcp_servers` and `tools` isn't enough for a conversation already in progress. The `server_name` of each `mcp_tool_use` block sent back (`serverName` in Java and PHP, `ServerName` in C# and Go) needs the new name as well. Since that edits earlier turns, the failing blocks might have to be dropped.

*The response handler.* Claude Opus 5.6 accepts a request whose input fits the context window, and a response that fills the window stops with `model_context_window_exceeded`. Code from Claude Opus 4.1 needs a check of `response.stop_reason` for that value.